A software architect is deciding whether a single AI worker should build an entire application or whether the job should be split among several. She would like to see how a product with real users divides the work.

Emergent, an AI platform for building software through conversation, splits it. Anthropic's case study calls the approach multi-agent orchestration, in which different Claude instances handle specialized tasks. Emergent's arrangement has four roles. One Claude instance manages frontend work, another handles backend logic, a third focuses on testing and a fourth manages deployment. Multi-agent orchestration is one of five core functions that Claude powers in Emergent's platform, alongside code generation, autonomous debugging, visual testing and architecture decisions. The architect can compare this four-way split with her own design.